**Strict tool use: when a streamed call arrives whole**

Strict tool use (`strict: true`) makes Claude's tool inputs follow a JSON Schema, and over a Claude API stream the input comes either one parameter at a time or all at once when the call ends. Two kinds of request are examples of the second pattern: requests with a JSON output format, and requests that Inference hooks govern. In both, the whole call arrives at the end.